The health checks for Claude Code's self-hosted Agent Proxy show whether it works. There are three, and they run on the proxy's machine as the proxy's account. Readiness uses the `/readyz` endpoint. Diagnostics use the `claude self-hosted-agent-proxy doctor` command. Traffic is confirmed by looking in the proxy's log for lines about the requests it forwarded.